The **Google Cloud** tile appears after you click **Connect workload** on the Claude Console's Workload identity page (`platform.claude.com/keys/workload-identity`). Selecting it starts a wizard for Workload Identity Federation that registers a federation issuer, creates an Anthropic service account, and creates a federation rule. Those three resources are what a Google Cloud workload needs on the Anthropic side to reach the Claude API. If you prefer the Admin API, send it the same values you would enter in the wizard.